**Q: In Claude Tag, a domain is both blocked and allowed for one of our channels. When does the block win?**

The result depends on the scope of each entry: channel (narrowest), workspace, or **Slack** (widest). Agent Proxy, which forwards or blocks the requests it receives, blocks the requests the block covers in three cases:

* The allow is a domain entry or connector at the same scope as the block.
* The block is at a narrower scope than the allow, such as a channel block against a **Slack** allow.
* Only the environment's network access setting allows the domain.

The block loses when a narrower scope allows the domain through a domain entry or connector. In an Anthropic-hosted environment, blocks also don't apply to pages Claude opens with its built-in fetch tool.